A developer at a podcast production company is writing the startup steps for a fresh machine that will handle an agent's work. She copied Anthropic's sample code for the program that runs there and assumed that the folder it names would take care of itself.

That program is `EnvironmentWorker`, the SDK worker for self-hosted sandboxes in Claude Managed Agents (beta), found in the Python, TypeScript and Go SDKs. Its samples use `/workspace` as the working directory, and the directory has to exist before the worker starts. In the Python SDK the setting is this argument to `EnvironmentWorker`:

```python
workdir="/workspace",
```

Her startup steps therefore need a fixed order: create `/workspace` first, then launch the worker. The requirement applies to the sample that serves custom tools, the tools her own code runs, alongside the built-in toolset.